**Q: Claude Code started up with a line saying "is set, so dangerous rm commands can run without a prompt". What is it telling me?**

That notice refers to `CLAUDE_CODE_EVEN_MORE_DANGEROUSLY_SKIP_PERMISSIONS`, an environment variable for Claude Code v2.1.311 or later. It means Bash `rm` and `rmdir` commands that target critical paths can run in `bypassPermissions` mode with no prompt, once managed settings and plugin hooks have loaded.

Removals can still get a prompt or denial after this line appears. If they do, look for a cause such as a deny or ask rule on Bash, Edit or Read, or a `PreToolUse` hook that answers `ask`. With the prompt gone, `rm -rf ~` can run unasked, so this belongs only in an isolated environment you can afford to lose.